**Q: I launched with `claude --allowedTools TaskCreate` and assumed the whole agent team would inherit it. My split-pane teammate has no task tools. Is that a bug?**

That's expected behavior. A split-pane teammate runs as a separate Claude Code process. It inherits your `--tools` list and your deny rules, but `--allowedTools` isn't passed along.

Use `--tools` instead. When that list names the task-tracking tools (such as `TaskCreate`, `TaskGet`, `TaskUpdate` and `TaskList`), the teammate has them on any model. Inheritance also takes tools away: a task-tracking tool that is missing from your `--tools` list, or that a deny rule names, is unavailable to the teammate.

Because `--tools` restricts the session's built-in tools to the ones it names, list the other built-in tools you use alongside the task tools.